The RainFocus connector for Claude handles write actions through per-tool approval. An organization's RainFocus admin enables each write action individually, tool by tool. The connector's Claude marketplace listing gives the reason: Claude "only gets the write access a given use case actually needs." RainFocus is the event marketing and management platform whose event data the connector exposes to Claude.